Section 8.1 of the FDA clinical protocol template, an asset of the clinical-trial-protocol skill in anthropics/healthcare, addresses the use of existing medical data. If an individual's medical chart or the results of diagnostic tests from regular medical care will be used for screening or as part of trial data collection, then Health Insurance Portability and Accountability Act (HIPAA) rules, other relevant federal or state laws, and local institutional requirements should be followed, as applicable. In that case Section 8.1 should note which information is to be obtained through review of existing data.